**Telling Claude the type and meaning of each argument**

When a function is offered to Claude as a tool, every parameter should come with its type and a detailed explanation. A date format parameter, for instance, can be declared as follows:

```python
"date_format": {
    "type": "string",
    "description": "A string specifying the format of the returned datetime. Uses Python's strftime format codes."
}
```

Entries like this are standard JSON Schema. They are placed under `"properties"` in the tool specification's `input_schema` section, which is where a Claude tool's parameters are described.